**Why does `anthropic.session.turn` outlast its parent span? A child running longer than its parent looks like a bug to me.**

That shape is normal in Claude Managed Agents traces (beta). The Claude API's `anthropic.session.turn` span, with `gen_ai.operation.name=invoke_agent`, covers one agent turn on one thread (one agent's conversation in the session), from running to idle. It hangs under the request that started it: `sessions.create` when you pass `initial_events`, or `sessions.events.send` for later messages and tool results. `sessions.create` returns as soon as the turn starts, so the turn keeps going after that request span closes.

To see how the turn ended, read `anthropic.session.turn.stop_reason`. It matches the stop reason on the `session.status_idle` event: `end_turn`, `requires_action` or `retries_exhausted`. Turn spans reach your backend through a telemetry destination registered in the Console.